**Will a ten-minute `mcpdo tools/call --load` run time out? And since a daemon is involved, where does it look for my scenario file?**

A long run won't be cut off. The load test executes inside the mcpdo daemon, on the connection's live client, using its transport, headers and OAuth tokens. The `mcpdo` process makes a single round trip for the entire run, so a large `--load-duration` or a long staircase of stages finishes normally. Each individual call is still subject to the connection's request timeout.

Files are opened by the `mcpdo` command, not by the daemon. Paths given to `--load-scenario`, `--load-args-file` and `--load-baseline` resolve against your current working directory, and `mcpdo` sends the parsed contents to the daemon along with the run.